A finance partner for an engineering group asks whether every task needs the strongest model. Cursor's arrangement, described in Anthropic's July 2026 customer story, shows one way to split the work. To balance cost and performance, Nate Schmidt's team paired Claude Fable 5 with faster, lighter models for routine work and brought it in for problems where capability was the constraint. Schmidt called that combination the most effective setup they had run. For the hardest cases his priority changes: "If I'm getting into a really gnarly problem–the p99 of problems–the thing I'm trying to optimize for is time to solution." The p99 means the hardest 1%. He said he thinks Fable is the best model for solving Cursor's hardest problems.